A security operations lead at a regional retailer wants her small team to automate its response routines. She is looking for one tool that helps write an automation, put it live, and run it, rather than a separate tool for each step.

CrowdStrike Falcon Fusion, a plugin listed in the Claude marketplace at claude.com/marketplace/plugins/crowdstrike-falcon-fusion, covers that span. It provides skills for authoring, deploying and executing Falcon Fusion workflows. The listing names five things it includes: live action discovery, YAML authoring with schema validation, workflow import and release, execution monitoring, and Falcon Next-Gen SIEM lookup files. To use it, she describes the workflow she wants in ordinary language. Claude then looks up the available actions, writes and validates the YAML that defines the workflow, imports it, and releases it for execution.